Claude Code Setup showed 195,067 installs on its marketplace listing on claude.com. The plugin analyzes codebases and recommends tailored Claude Code automations such as hooks, skills, MCP servers and subagents. Alongside the install count, the listing offered a "View source" link for the plugin source and explained how to invoke the plugin's automation recommender with prompts.